**Q: Just to confirm before I show this to my team: a protocol from Anthropic's clinical-trial-protocol-skill is only a preliminary draft, with no regulatory standing. Is that right?**

Yes. The disclaimer in the clinical-trial-protocol-skill (GitHub repository anthropics/life-sciences) says the tool provides a preliminary clinical study protocol based on NIH/FDA guidelines and similar trials. It spells out what the output does not constitute. The protocol is not an official determination or approval from the FDA or from an IRB (institutional review board). It is not medical, legal or regulatory advice. It also carries no guarantee of regulatory or clinical success.